**`connection_id`, `user_profile_id`, or `token`: pick one**

`connection_id`, `user_profile_id`, and `token` are the targets accepted by `https://auth.claude.com/v1/oauth/revoke` in Claude Platform OAuth (beta), and a request sends exactly one plus client authentication. An `ocon_` ID ends one connection; a `uprof_` ID ends all of the app's connections on that profile. An access or refresh token ends its connection and every token of it, except that an access token under the deprecated `org:billing_attribution` scope ends only itself. `token_type_hint` is accepted and ignored.

```json
{
  "connection_id": "ocon_01HV9Z",
  "client_id": "<client ID>",
  "client_assertion_type": "urn:ietf:params:oauth:client-assertion-type:jwt-bearer",
  "client_assertion": "<JWT from the identity provider>"
}
```